# Worked example: taking stock of an organization with Claude API beta endpoints

An administrator wants an overview of three things: who has been invited to the organization, which buckets are registered, and what is set for a Google Cloud project. Three `GET` requests from the Claude API beta reference supply it.

**Invites come first.**

```
GET /v1/organizations/invites
```

List Invites returns the organization's invites. Noticing that a colleague is missing, the administrator sends `POST /v1/organizations/invites`. That endpoint, Create Invite, invites a user to join the organization by email.

**External Storage is next.** The term refers to buckets in the organization's own cloud account that have been registered through the API.

```
GET /v1/organizations/external_storage
```

Results are ordered newest first, so recent registrations come before older ones. For a closer look at one entry, the administrator adds its ID and calls `GET /v1/organizations/external_storage/{external_storage_id}`, which gets a single External Storage in the organization.

**The Google Cloud project is last.**

```
GET /v1/organizations/providers/google/projects/{project_number}/data_controls
```

This endpoint is named Get Google-Managed Project Data Controls. With the project's number in place of `{project_number}`, it returns the encryption keys and storage buckets that the project has for Claude on Google Cloud's Agent Platform. Each region's status is part of the answer, so the administrator can read the result region by region.